**Q: `parsed_output` is null in my TypeScript app and no exception fired. I'm also about to add web search. Anything to change?**

A null `parsed_output` from `messages.parse()`, the helper that validates Claude's reply against your schema, is what you get when `content` is empty. On Claude Opus 5.6 and Claude Sonnet 5.6 that can happen with `stop_reason: "schema_enforcement_failed"`, so check the stop reason. Cut-short JSON behaves differently: the helper raises an error. The Python and TypeScript SDKs both work this way.

Web search does require a change. `messages.parse()` reads the first `text` block, while the structured JSON should be read from the last one. With server tools, call `messages.create()` with `output_config: {format: {...}}` and read the last `text` block yourself.